**`disableAutoUpdates` in Code sessions**

`disableAutoUpdates` is a Claude Desktop on 3P (third-party) configuration key that, for local Code sessions, stops automatic plugin updates. The exception is a user who sets Claude Code's `FORCE_AUTOUPDATE_PLUGINS` variable. The key does not govern self-updates of the embedded Claude Code engine. That engine never updates itself, whatever the key says, because the app's own updater manages its version.